**Who can read a granted profile on a shared Windows machine**

Every sandboxed session on a Windows machine, whatever its own configuration says, can read the granted directories of a user's profile once that user has opened them. The access is not tied to one session or one user, and it ends only when the grant itself is taken away. This machine-wide reach is a stated limit of the profile read grant in the Anthropic Sandbox Runtime (srt) Windows alpha.